**We're porting a Claude extraction service from PHP to Java. The PHP model has a few nullable fields that are optional in the structured outputs schema, and I expect them to carry over the same way. Right?**

They won't. The two Claude SDKs treat required fields differently. In PHP, a nullable `?type` property becomes an optional field, and only non-nullable properties are required. A schema that the Java SDK derives from a class always marks all of its properties as required. Jackson's usual switch has no effect either, since the SDK ignores the `false` value in `@JsonProperty(required = false)`.

```php
public ?string $coupon; // PHP SDK: optional
```

```java
@JsonProperty(required = false)
public String coupon; // Java SDK: still required
```

Plan for each of those fields to be required in the class-derived schema after the port.